Dmitri studies for his nursing exams with free Claude and has to stop sooner than a classmate who quizzes herself with it for longer stretches. He suspects his account is faulty. The likelier explanation is the plan. Claude subscription plans such as Pro, Max, Ultra and Team come with different usage allowances, meaning different amounts of interaction with Claude over a period before a limit has to reset, and paid plans offer higher limits. If Dmitri wants more room, the step is to compare the usage allowance of each plan and move to a paid one. The plan isn't the only variable, though. Conversation length and complexity, the features used, the chosen model and the effort level also affect how quickly usage is consumed.